**We prepay usage credits for Claude Enterprise. If the balance runs out, it only affects the heaviest users, correct?**

No, it affects everyone. When your organization prepays usage credits, the organization ceiling, meaning the total the organization can draw, is your remaining prepaid credit. At zero, usage pauses organization-wide until credits are added. Since no group cap or per-member override lets anyone draw beyond the ceiling, a member with room left under their own limit is paused along with the rest. For that reason, a prepaying organization should have its budget owner involved in every ceiling change.